Teams that customize the request body through their shell environment found that Claude Code background sessions ignored the customization before v2.1.206. With that release, an override exported in the shell doing the dispatching was passed through to the sessions running in the background, the ones managed in the research-preview agent view. The variable that carries the override is `CLAUDE_CODE_EXTRA_BODY`.